# How to connect Claude Code to GitHub for code reviews

GitHub runs a remote Model Context Protocol (MCP) server that lets Claude Code work with pull requests and issues. It authenticates with a GitHub personal access token (PAT) that you pass as a header.

1. Open your token settings at `https://github.com/settings/personal-access-tokens` and generate a new fine-grained token. Give it access to the repositories you want Claude to work with.

2. Add the server, putting your token where `YOUR_GITHUB_PAT` stands:

```bash
claude mcp add --transport http github https://api.githubcopilot.com/mcp/ \
  --header "Authorization: Bearer YOUR_GITHUB_PAT"
```

3. Verify the connection. `claude mcp add` does no credential check when it saves the entry, so it accepts the literal placeholder without complaint, and the server fails to connect afterward. Run `/mcp` in Claude Code and look at the `github` row. A checkmark means the server is connected. An ✘ marks bad credentials, and the failure detail includes the HTTP status GitHub sent back, such as a 401.

4. Ask for the work in plain language:

```text
Review PR #456 and suggest improvements
Create a new issue for the bug we just found
Show me all open PRs assigned to me
```

When you inspect other servers in the same places, an unexpanded environment variable reference is normal. For any server in local, project or user scope, the URL or command line in the `/mcp` detail view prints a `${VAR}` reference by its name, and so do `claude mcp list` and `claude mcp get`. Servers provided by your organization's `managedMcpServers` setting show just the URL's host there.